If your product shows a list of which customers are currently linked, something has to refresh it, since a customer can unlink at any time without Anthropic telling you. A shorter gap between refreshes surfaces an unlink earlier but sends more requests, and a longer gap saves requests while leaving the list stale for longer. Checking every customer on a schedule is the approach that keeps that view current in Linked billing, part of Claude Platform OAuth, which is in beta.